Dev is debugging a Windows app for online debate practice. On a freshly created manager object, asking it to pause fails silently, while asking it to stop reaches the SDK. He wants to know why the two behave differently.

His class is the `RecordingManager` from the Zoom plugin's cloud recording example for the Zoom Video SDK, in Anthropic's knowledge-work-plugins repository. Its constructor sets `m_recordingHelper`, the pointer to the SDK's recording helper, to `nullptr`. `StopRecording()` fetches the helper when it is not yet held:

```cpp
if (!m_recordingHelper) {
    m_recordingHelper = m_sdk->getRecordingHelper();
}
```

`PauseRecording()` and `ResumeRecording()` do no such fetch. Each begins with this line and prints nothing:

```cpp
if (!m_recordingHelper) return false;
```

Pausing and resuming therefore depend on an earlier call having obtained the helper, such as `CanStartRecording()`, which `StartRecording()` also calls.